`--update` and `--status` are two modes of the `/law-student:study-plan` skill in Anthropic's claude-for-legal repository. With `--update`, the skill re-reads `session_history` (the log of completed sessions in `study-plan.yaml`), adjusts the subject weightings and fills in the upcoming daily schedule. With `--status`, it shows what is on deck today or this week, the score trend, and what is slipping.

```
/law-student:study-plan --update
/law-student:study-plan --status
```